Showing how far a long job has got takes a JSON state with `progress`, `total`, `done` and, optionally, `message`. The fill of the bar is sized by dividing `progress` by `total`, and the label changes once `done` is set:

```javascript
fill.style.width = `${(state.progress / state.total) * 100}%`;
```

```javascript
if (state.done) {
  label.textContent = "Complete";
  fill.style.width = "100%";
}
```

One handler, `app.ontoolresult`, receives the state. It fires at job completion, and it also gets intermediate updates provided the server streams them. The `build-mcp-app` skill of the `mcp-server-dev` plugin offers this design as its progress (long-running) widget template.